**I don't have a bug, just something I'm curious about regarding anthropics/k12-teacher-skills. Am I right that a GitHub discussion is the place to ask?**

Yes. The CONTRIBUTING.md of anthropics/k12-teacher-skills, the repository of agent skills included with Claude for Teachers, has a "Questions" heading with one instruction: "Open a discussion on GitHub." Discussions are the channel it names for contributors' questions. Reporting a problem follows a different route in the same guide, which is to open a GitHub issue. So if you want to ask how something in the repository works, start a discussion, and if you have found a bug, file an issue.